Before giving up an afternoon to a setup interview, a plant manager asks what she will actually have at the end of it.

The `onboarding` skill, which sets up the Claude for Manufacturing plugin for a plant, produces six outputs:

1. The `## Plant context` memory block, the configuration every skill reads.
2. The config profile page, a readable rendering of that block.
3. The setup summary, in plain language.
4. The time configuration report, covering time zones, shift and day boundaries and the offset self-check.
5. The gaps list, naming every missing item, the skills it affects and how each one degrades.
6. The connector options table, for named systems outside the four supported connectors (Microsoft 365, Oracle NetSuite, Infor M3 and Autodesk Fusion).

The skill calls the gaps list its most useful output. Setup never blocks, so anything she defers lands on that list.